**Four support tickets from a customer that holds its own EFS bucket**

Harbor Analytics gets Enterprise Frontier Safeguards (EFS) through a platform on Claude Platform and holds its own storage bucket. These tickets show how the platform's support team answered.

**Ticket 1: "Can your team respond to this Safety Case for us?"**
The team declined. A customer that holds its own bucket reviews its own Safety Cases, and the platform can't respond to them. The platform's team does the review only when the platform holds the customer's bucket.

**Ticket 2: "Then should we follow the Enterprise Frontier Safeguards FAQ instead of asking you?"**
Support asked Harbor to keep writing in. The platform is still Harbor's contact for Safety Cases, and that FAQ doesn't cover a company that gets EFS through a platform.

**Ticket 3: "Send us the Access Transparency record for our Sealed Safety Data."**
There was nothing to send. On Claude Platform there is currently no Access Transparency record for safety data in a bucket, so a customer's Sealed Safety Data has none.

**Ticket 4: "Will Anthropic email us if our bucket breaks?"**
Support said not to expect it. When a bucket fails its daily check, or a key is revoked or disabled, Anthropic usually emails the platform's organization and not the customer. The platform passes the news to whichever customer holds the key or bucket, and that customer fixes the failure in their cloud account. Because the email alone can't be counted on, support asked Harbor to check that new objects keep arriving. The platform also subscribes to encryption key events and customer-owned storage events, which Claude Platform offers. Recovery follows the same steps as for any failed key or failed bucket.